One afternoon is enough, according to Anthropic's Zero Trust for AI agents guide, to produce a concrete map of a security team's detection coverage. The method is to run a handful of small, safe tests and see which of them the logging already in place picked up. The tests are mapped to the attacker techniques catalogued in MITRE ATT&CK and come from an open-source library called Atomic Red Team.